**Palette reference: the four colors of Sunset Boulevard compared**

Sunset Boulevard, a theme in the theme-factory skill of Anthropic's anthropics/skills GitHub repository, uses a palette of exactly four colors. The table sets each name beside its hex code and its job.

| Color | Hex code | Role |
|---|---|---|
| Burnt Orange | `#e76f51` | Primary accent color |
| Coral | `#f4a261` | Secondary warm accent |
| Warm Sand | `#e9c46a` | Highlighting and backgrounds |
| Deep Purple | `#264653` | Dark contrast and text |

The roles divide into two pairs. Burnt Orange and Coral are the accents, with Burnt Orange ranked first. Warm Sand and Deep Purple do other work: Warm Sand covers backgrounds and highlights, and Deep Purple supplies the dark contrast and the color of text. Deep Purple is the only one of the four that is assigned to text, and Warm Sand is the only one assigned to backgrounds.

This palette is paired with a set of recommended purposes. According to the theme's file, Sunset Boulevard is best used for inspirational content, event promotions, lifestyle brands, marketing presentations and creative pitches. An event promotion built with the theme, for example, could place Deep Purple text on a Warm Sand background and use Burnt Orange as its leading accent.